A freelance developer has agreed to put video meetings inside a client's iPhone app. She wants two things before she writes any code: the general documentation, and the class-by-class reference she can check while working.

The Zoom plugin, a partner-built Claude plugin in the anthropics/knowledge-work-plugins GitHub repository, names both. The plugin helps with planning, building and debugging Zoom integrations, and among its files is an iOS Reference Map for the Zoom Meeting SDK. That map lists two sources:

- Docs: https://developers.zoom.us/docs/meeting-sdk/ios/
- API Reference: https://marketplacefront.zoom.us/sdk/meeting/ios/annotated.html

The two addresses sit on different hosts. The iOS docs are on developers.zoom.us, while the API reference is on marketplacefront.zoom.us and opens at `annotated.html`. She bookmarks both. The map is at `partner-built/zoom-plugin/skills/meeting-sdk/ios/references/ios-reference-map.md` in the repository.